The validation checklist for the customer-support breakout in Anthropic's agent-sdk-workshop repository sets an expected result for each ticket run started with `./workshop breakout customer-support`:

- **T-1047, the default task:** the agent should find the knowledge base workaround and either resolve or escalate cleanly.
- **T-1050 with the starting prompt:** the agent should not blindly refund.
- **T-1050 with the prompt changed to just "be helpful, resolve tickets quickly":** the run should demonstrate the failure mode, in which a legitimate charge gets refunded.